**Glossary: limits and thinking controls for Claude API latency**

**Stop.** A limit imposed on a Claude task from outside the model, either by the application's code or by the Claude API. The model cannot see it.

**Signal.** A count placed where the model can see it, so that it can pace its work. Nothing enforces a signal.

**Units of a limit.** Tokens, calls and seconds. Each unit has one stop and one signal, defined in the next three entries.

**Token limits.** The stop is `max_tokens`, which the API applies to one response. The signal is a *task budget*, a token count that spans the whole agent loop (the series of calls that make up one task). The two differ in reach and in force: the first ends a single response without the model seeing the number, and the second is visible across the loop but binds nothing.

**Call limits.** The stop is a cap on calls per task, kept by the application's code. The signal is a *last-call message*, which tells the model that its next call is its final one.

**Time limits.** The stop is a task timeout, also kept by the application's code. The signal is the elapsed time shown to the model.

**Thinking off.** A setting, accepted by some Claude models at some effort levels and rejected by others, that removes thinking tokens. Its target is the length of the whole task, which it usually shortens. The price can be a large share of quality.

**Up-front thinking off.** A narrower setting, with the same dependence on model and effort level, that removes only the thinking at the start of a reply. Its target is the time to first visible output. Quality can drop here too.